**Measuring token usage across a multi-step Skills workflow**

A workflow that makes several API calls gets a separate usage report with each response, so an overall total has to be accumulated in code. The Claude Cookbook's financial Skills notebook of October 15, 2025 does this in Python with the Anthropic SDK: each of its three document steps adds input and output token counts to a shared two-key dictionary, and the closing summary prints input, output and their sum. That dictionary is named `pipeline_tokens`.

```python
pipeline_tokens = {"input": 0, "output": 0}

# ppt_response and pdf_response are the responses from the PowerPoint and PDF steps
pipeline_tokens["input"] += ppt_response.usage.input_tokens
pipeline_tokens["output"] += ppt_response.usage.output_tokens
pipeline_tokens["input"] += pdf_response.usage.input_tokens
pipeline_tokens["output"] += pdf_response.usage.output_tokens
```